`ZoomMtg.join()` receives, in the Zoom plugin's example for Zoom Meeting SDK Web Client View, a payload with `signature`, `meetingNumber`, `userName`, `passWord` and `success`/`error` callbacks. Optional fields such as `userEmail`, `tk` and `zak` are attached only when they hold real values, since passing undefined for some optional fields can cause runtime join errors.

```javascript
const joinPayload = {
  signature: signature,
  meetingNumber: meetingNumber,
  userName: userName,
  passWord: passWord,
  success: (res) => console.log('Joined meeting'),
  error: (err) => console.error('Join failed:', err)
};

if (userEmail) joinPayload.userEmail = userEmail;
if (tk) joinPayload.tk = tk;
if (zak) joinPayload.zak = zak;

ZoomMtg.join(joinPayload);
```